# Thinking blocks and the Claude prompt cache

Thinking blocks hold Claude's reasoning in an assistant turn. They interact with prompt caching, the Claude API feature that reuses a prompt prefix made of tools, system and messages levels, in four ways.

First, a thinking block cannot be cached directly with a `cache_control` marker. It can still be cached along with surrounding content when it appears in a previous assistant turn, and it then counts as input tokens when read from the cache.

Second, the thinking configuration is rendered into the prompt. That configuration includes the mode and, in extended mode, `budget_tokens`. Changing it always invalidates message blocks. On models that render the configuration ahead of tools and system content, those two caches are invalidated as well.

Third, models differ when a request with thinking receives non-tool results, meaning content other than tool results. Thinking blocks are preserved by default on Claude Opus 4.5 and later Opus models, Claude Sonnet 4.6 and later Sonnet models, Claude Haiku 5.5, and every Claude Fable and Claude Mythos model, so the cache stays valid. On other models, such as Claude Haiku 4.5, all previously cached thinking blocks are stripped from context. The messages that follow those blocks leave the cache, while the tools and system caches remain valid.

Fourth, the API may drop a thinking block that is not preserved on a particular request. The cached prefix then differs from that block's position onward for that request. Only the messages cache is affected. When the receiving model can read the blocks and the application passes them back unchanged, the cache stays intact.